Anthropic Interviewer, the research survey tool on Claude Free, Pro and Max, can lead to two kinds of published material for sessions completed on or after March 23, 2026. First, Anthropic may publish and share research summaries that are aggregated or de-identified. Second, Anthropic may publish and share a participant's own responses in de-identified form, consistent with the choices that the participant makes during a session, where applicable.